# Troubleshooting Latency Incentives in a Claude Multi-Agent Team

These entries apply to the Claude Cookbook's Python notebook on latency pressure and budgets, in which a lead agent and its helpers see a shared elapsed-time clock. It compares three arms: no clock, clock with pressure (a time-matters sentence), and clock with a budget. The default model is `claude-fable-5-1`; results may differ on Claude Opus 5 and earlier models, where the approach is not fully tested.

**Symptom: all three arms look the same.**
Rule out wiring first. Run the team once and pass the result to the notebook's four readers:

```python
print_summary(result)       # the answer
show_first_prompts(result)  # what the agents were told
show_clock_lines(result)    # clock lines each agent saw
show_timeline(result)       # spawns, reports, final answer
```

`show_clock_lines` prints "No agent was shown a clock in this run." when no clock lines were logged. If the clock did reach every agent, examine the task. Work that offers nothing to trade looks identical in every arm, so switch to a task where thoroughness and speed compete.

**Symptom: the team finishes past its budget.**
Check how long the task normally takes. A budget works better on longer tasks than on brief ones. For a job lasting a minute or two, half that time hardly allows any work, and Claude (here `claude-fable-5-1`) may overrun the budget rather than give up on the task. `show_timeline` reports how many seconds inside or past the budget the lead answered.

**Symptom: the team hurries but ignores your time target.**
The pressure sentence contains no number. When you have a latency target that the team should pace itself against, put a budget on the clock line, for example `[elapsed 252s / 600s]`.